Couples using a wedding-planning app chat about venues first and link their guest-list service later. The service is an MCP server, an outside tool provider that the Messages API reaches through the MCP connector. The developer needs to know which flags let Claude Opus 5.6 pick it up partway through the chat.

Adding an MCP server mid-conversation is in beta and takes two headers. The first is always `inline-tools-2026-09-15`. The second is one `mcp-client` header, either `mcp-client-2026-09-15` or `mcp-client-2026-11-21`. Send only one of that pair, and confirm that your platform accepts the one you choose.

In the Python SDK, pass them to `client.beta.messages.create`:

```python
betas=["inline-tools-2026-09-15", "mcp-client-2026-09-15"],
```

The headers are not a one-time setup step. Every request that continues the conversation keeps sending both, so set them where all later turns are built.